Leaders in Sales, Legal, HR, Marketing, Operations and Finance are the intended audience when their week revolves around spreadsheets, slide decks, documents and cross-tool workflows. The event built for them centers, by Anthropic's description, on the weekly work these leaders already do, on the product itself and on the people who make it. That event is the Virtual Claude Workshop.